Connectors, Connector Requests and Connector Request Blocks joined the Admin API resources supported by Anthropic's `ant` CLI in version 2.18.0, released on 2026-12-09. The same version added support for two operations on the IP allowlist, reading it and replacing it. On the authentication side, 2.18.0 began saving the account ID together with the login.